**On-call runbook: an agent on the Claude API with eagerly streamed tools stops making progress**

Applies to Python and TypeScript services whose user-defined tools set `eager_input_streaming: true`, the option that streams tool input without server-side buffering or validation.

**Step 1. Read `stop_reason`.** Only `tool_use` permits a tool to run. If logs show a tool executing after any other stop, treat it as a bug even when the input parsed, because a cut-off input usually still forms a valid partial object. For the other values, no tool runs:

- `max_tokens`: send the request again with a higher `max_tokens`.
- `model_context_window_exceeded`: shorten the conversation.
- `pause_turn`: continue the turn.
- `refusal`: stop.
- `schema_enforcement_failed`: stop, as with a refusal.

**Step 2. Look for an error thrown from the tool runner loop.** The Python and TypeScript tool runners (beta) surface JSON that cannot be parsed at all as an error from their iteration. The service should wrap that loop. The block never completed, so no `tool_use_id` exists for an error `tool_result`, and the recovery is to re-issue the request.

**Step 3. Inspect what the retry handler catches.** A handler that catches everything will report an expired credential or a rate limit as bad JSON. It should catch the parse error alone and rethrow the SDK's typed API errors, such as `AuthenticationError` and `RateLimitError`.

**Step 4. Confirm the retry limit.** Re-issuing must be capped. If the same request repeats without end, add a maximum attempt count and let the final failure propagate.